# Onboarding memo: working with Claude Fable 5.2 on the research agent

Welcome to the team. Our research agent calls Claude Fable 5.2 (`claude-fable-5-2`) through the Claude Messages API, and you should know how thinking behaves before you edit any requests.

Claude models split into three groups. Some think only when a request sets the `thinking` parameter. Others use adaptive thinking, in which Claude determines when and how much to think, whenever `thinking` is omitted. The third group has adaptive thinking always on.

Our model is in that last group, so don't look for an off switch. Pinning an earlier version wouldn't provide one either: Claude Fable 5.1 (`claude-fable-5-1`) and Claude Fable 5 (`claude-fable-5`) behave the same way, as do Claude Mythos 5.2, 5.1 and 5 (`claude-mythos-5-2`, `claude-mythos-5-1`, `claude-mythos-5`).

What you can adjust is depth. Adaptive mode is steered by `effort`, not by a token budget, and the setting belongs in `output_config`:

```json
"output_config": {"effort": "medium"}
```

The scale runs `low`, `medium`, `high`, `xhigh`, `max`, from the least thinking to the most. Not every model supports `xhigh` and `max`, so confirm support on the Effort documentation page before using them.

To see what thinking output looks like, try this with the `ant` CLI. It uses Claude Opus 5.6, another always-on model, and passes the request as a YAML heredoc:

```bash
ant messages create <<'YAML'
model: claude-opus-5-6
max_tokens: 16000
thinking:
  type: adaptive
  display: summarized
messages:
  - role: user
    content: Outline a method to compare three caching strategies.
YAML
```

The `display: summarized` line asks for a summary in each `thinking` block. In our Python code, the matching argument to `client.messages.create` is `thinking={"type": "adaptive", "display": "summarized"}`.